**The system message as a special case in the Claude PHP and Ruby SDKs**

On Claude API version `2026-10-21`, the PHP SDK and v2 of the Ruby SDK give each message role its own class: user, assistant, and system. The system class differs from the other two in its fields and in some of its nested names.

**Two beta fields belong to it alone.** Only `BetaSystemMessageParam` carries `clearAt` and `outputConfig` in PHP, or `clear_at` and `output_config` in Ruby. The languages respond differently to code that ignores this. PHP's `BetaMessageParam::with()` drops both values when the role is user or assistant. Ruby raises a `NoMethodError` when either method is called on a user or assistant message, where earlier versions returned `nil`. A Ruby loop that calls `clear_at` on every message of a conversation therefore fails at the first user turn.

**The `ClearAt` enum followed its field.**

| SDK | Before | Now |
| --- | --- | --- |
| PHP | `BetaMessageParam\ClearAt` | `BetaSystemMessageParam\ClearAt` |
| Ruby | `BetaMessageParam::ClearAt` | `BetaSystemMessageParam::ClearAt` |

The Ruby name is under `Anthropic::Beta`.

**Content types have new names.** PHP renames `MessageParam\Content` to `MessageContentParam` and `BetaMessageParam\Content` to `BetaMessageContentParam`. Its PHPStan types take the new names as well, so `ContentShape` reads `MessageContentParamShape`. Ruby removes `MessageParam::Content` and `BetaMessageParam::Content` in favor of `Anthropic::MessageContentParam` and `Anthropic::Beta::BetaMessageContentParam`. For a system message, Ruby code uses `SystemMessageParam::Content` or `BetaSystemMessageParam::Content` instead. Ruby's `Role` enum modules are still in place.